`competitor-ads-scan` is the competitor ads skill of the PaidSync plugin in the Claude marketplace. It is used when someone asks what competitors are running, or asks for competitor ads, Ad Library research or new ad angles. The skill reads the ads of named competitors in Meta's Ad Library and groups the themes that it finds in them.